CoCounsel Legal is an external plugin kept in Anthropic's claude-for-legal GitHub repository, in the folder external_plugins/cocounsel-legal. Its job is to bring Westlaw Deep Research into Claude, so that legal research with cited reports can be run from a Claude conversation. The plugin is intended for people who subscribe to CoCounsel Legal. The repository that hosts it, Claude for Legal, collects reference agents, skills and data connectors for legal workflows.